**My script crashes on one rate limit entry that has no display name and a null model list. What is it?**

Check its `group.type`; it may be the entry for the Message Batches API. Claude's Rate Limits API returns groups other than model groups, and the batch entry in the sample response from `/v1/organizations/rate_limits` is:

```json
{
  "id": "rlt_01EyY8kq14eviKJPgepbgBH4",
  "type": "rate_limit",
  "group": { "type": "batch", "id": "rlg_01Wn3pBz6kCg9vHtQ7mLxD5a" },
  "models": null,
  "limits": [{ "type": "enqueued_batch_requests", "value": 500000 }]
}
```

Its group type is `"batch"`, the `group` object has no `display_name`, `models` is `null`, and its limiter is `enqueued_batch_requests`. Only `model_group` entries have a `display_name` and a model list, so your script should test for those fields before reading them. The `500000` is the sample's value; read your own from the response.